To be safe, a meeting-notes product renews the customer's Claude token before every single summary. With Linked billing (Claude Platform OAuth, beta), each renewal also replaces the refresh token, and most of these renewals aren't needed.

The pattern in Anthropic's Python refresh sample is a function, `refresh_connection(connection_id, *, force=False)`, that runs from your schedule. It returns a tuple: a current access token and its expiry in Unix seconds. While more than 10 minutes remain, it returns the stored token and sends nothing:

```python
REFRESH_MARGIN_SECONDS = 600

# inside refresh_connection(); tokens came from your secret store
if not force and tokens.expires_at - time.time() > REFRESH_MARGIN_SECONDS:
    return tokens.access_token, tokens.expires_at
```

Schedule it for each customer more often than every 10 minutes, so that a call always lands inside the margin. When a token that isn't close to expiry has to be replaced anyway, pass `force=True`:

```python
token, expires_at = refresh_connection(connection_id, force=True)
```